**Annotated listing: six lines that combine typed and untyped input**

The listing below shows how the Anthropic Go SDK, the Go client for the Claude API, sends a documented body field and an undocumented one in the same request. The `Foo` types are invented for illustration and don't exist in the library.

```go
params := FooNewParams{
	ID: "id_xxxx",
	Data: FooNewParamsData{
		FirstName: anthropic.String("John"),
	},
}
client.Foo.New(context.Background(), params, option.WithJSONSet("data.last_name", "Doe"))
```

**The struct literal.** Everything that the types know about is set in the ordinary way. `ID` is assigned directly, and `FirstName` is set inside the nested `FooNewParamsData` value with `anthropic.String("John")`.

**The argument order.** The context comes first, the params second, and request options follow. A request option is a value returned by a function in the `option` package that adjusts the request's configuration.

**The first argument of `option.WithJSONSet`.** It is a path in the syntax of sjson, the Go library at github.com/tidwall/sjson. The dot descends one level, so `"data.last_name"` places `last_name` inside the body's `data` object instead of creating a top-level key.

**The second argument.** This is the value to write, here the string `"Doe"`.

Two variations are worth knowing. An undocumented body field can also be attached to the params themselves by calling `SetExtraFields` on the struct, which is the alternative to the request option. And if the undocumented parameter is meant for the URL's query string, neither body technique applies: pass `option.WithQuery()` in the position where `option.WithJSONSet()` appears above.